**Q: We've got a shopping agent on the commerce-agents packages and I want tests in CI before we ship. What does the commerce-builder plugin give me for that?**

Run `/author-commerce-evals`. This command, one of four in the commerce-builder Claude Code plugin from Anthropic's anthropics/commerce-agents repository, builds the eval suite for a commerce agent. The suite has three parts: a runner, the first ten cases written against your own catalog, and a replay gate for CI. The plugin's README says to re-record after every prompt, skill, or runtime change.